**Late result placement in a continue request**

A late result is an async tool call's result that your code delivers in a later request. On a message thread (the Claude Messages API beta that stores a conversation server-side, header `message-threads-2026-08-12`), its position follows two rules. It goes in the first message of the continue request, the request that sends only new messages along with `previous_message_id`. Inside that message, it comes before any text.